**Where Claude Science runs code**

Claude Science now lives inside Claude, where you turn it on. The standalone Claude Science desktop app has closed, and people who used it can bring their work over at claude.ai/move-claude-science.

Claude can run Claude Science code in three places, which differ in setup, file access and GPU support.

*Anthropic's cloud* is the default. It needs no setup and suits quick analyses and small datasets. Code there sees only the files attached to the chat, and it has no GPUs.

*Your own computer* is the best choice for keeping data loaded longer. It can be a Mac, a Linux computer or a Windows PC. Two kinds of hardware have a minimum Claude desktop app version: 19.9903 for Intel Macs and 19.17116 for Windows on Arm PCs. Claude can use chat attachments and also folders that you add. NVIDIA and Apple silicon GPUs both work here, with extra setup.

*A server, lab machine or cluster* is meant for large or long-running jobs. The machine must be a Linux machine, an Apple silicon Mac, or a Windows PC with WSL (Windows Subsystem for Linux). Claude works with files in the folders you name and with files attached to the chat. There is one exception: attachments aren't available on a Mac connected with remote control, the connection method in which you run one command on the machine. NVIDIA GPUs are supported on these machines, and Apple silicon GPUs are supported with extra setup.